At an engineering consultancy, developers rely on Claude looking things up online while they code, but the administrator wants general chat to work without searching. Claude Desktop on third-party (3P) can remove a web tool from one part of the app and keep it in the other. In `disabledBuiltinTools`, she writes the entry as an object with `surfaces`, where `"claude"` stands for the Claude tab and `"code"` stands for Code sessions:

```json
[{ "tool": "WebSearch", "surfaces": ["claude"] }, "mcp__none__none"]
```

This list takes Web Search out of the Claude tab and leaves it available in Code. Objects need Claude Desktop 19.9903.0 or later; an earlier version skips them and leaves the tool on everywhere. The plain name `mcp__none__none` matches no tool and is there because an earlier version turns off every built-in tool when all entries are objects.